A team building a recipe-planning assistant already keeps user preferences in its own database. They want Claude to remember things like a household's dislike of mushrooms between chats, and they want those notes to sit beside the rest of their data. Their question is where Claude's notes would actually be saved.

With the memory tool on Claude Platform, the notes are saved wherever the team chooses. The tool is client-side: Claude asks for a file operation, and the team's application carries it out on the team's own infrastructure. The location and format of storage are the developer's decision, and the memory exists entirely inside the application.

In the Python SDK, subclassing `BetaAbstractMemoryTool` backs memory with custom storage such as a database. That helper sits in the SDK's beta namespace, although the memory tool itself needs no beta header. The tool is available on all Claude 4 and later models.